On his last day at a clinic's analytics group, a data engineer wants to hand back a clean laptop. He opens Claude Code in the terminal, types the sign-out command, and tells his manager that his sessions are gone:

```text
/logout
```

Running `/logout` in Claude Code doesn't delete session data from the computer, so his transcripts are still on disk. The clinic runs Claude Code under a HIPAA configuration on a Claude Enterprise plan, and deleting local session data is the organization's job.

The `claude purge` command (Claude Code v2.1.288 or later) removes most of the data. Signed in as him, with Claude Desktop quit and every Claude Code session exited, the administrator runs:

```bash
claude daemon stop --any
claude purge --all --yes
```

The purge leaves some data behind, such as `~/.claude/paste-cache/`. Wiping the computer with a device management tool removes everything.